SEP-2085, created on 2025-12-05 for the Model Context Protocol (MCP) project, addressed the absence of any defined process for amending the MCP governance document. It noted that the governance structure might need to adapt as the project grew and its community evolved. Without a process, changes could have been made ad hoc, lacking proper community input or clear authority for making them. SEP-2085 set out its succession and amendment procedures while project leadership was stable, with the aim of ensuring continuity and giving clear guidance for future scenarios.